**Does a higher Claude price buy lower latency?**

*I'm used to premium tiers being the fast lane. If I pay for Fable, do responses come back sooner?*

In the current Claude lineup the cheapest model has the quickest rating. Base prices below are per million input / output tokens:

| Model | Price | Comparative latency |
| :-- | :-- | :-- |
| Claude Fable 5.2 | $8 / $40 | Moderate |
| Claude Opus 5.6 | $4 / $20 | Moderate |
| Claude Sonnet 5.6 | $2 / $10 | Fast |
| Claude Haiku 5.5 | From $0.10 / $0.50 | Fastest |

Claude Fable 5.2 costs twice as much as Claude Opus 5.6 and shares its Moderate rating. The labels only rank these models against each other. Prompt length, output length and thinking effort determine the latency you measure.